An application that edits the top-level `effort` value from one Claude Sonnet 5.5 request to the next loses its prompt cache. To shift how much the model thinks mid-conversation and preserve the cache, run with adaptive thinking and use a per-message effort change, which is in beta. Attempting such a change while up-front thinking is turned off with the following setting produces a 400 error:

```json
{"thinking": {"type": "between_tools"}}
```